**If I ask Claude Tag about an account, who sees the reply?**

I assumed it would come back to me alone and I'd have to forward it to the rest of the account team.

**Answer:** There is nothing to forward. Claude Tag, the Claude you add to a channel and mention as @Claude, responds to deal and account questions in the thread. Everyone working on that account reads the same answer. This applies when the CRM is connected to the channel where you ask. The thread is also where fixes happen: when a teammate corrects a detail there, such as a contact's role, Claude revises its answer.